Claude Cowork gives Claude two routes to the web. One is a browser built into the Claude Desktop app. The other is the user's own Chrome browser, which Claude reaches through the Claude in Chrome extension. On Team and Enterprise plans, organizations have browser controls for Cowork, and the two options are independent: an organization can enable only the built-in browser, only Claude in Chrome, both of them, or neither.